A veterinary clinic's appointment bot, built in C# on `claude-sonnet-5-6`, has two code paths. The one that lets the SDK run tools never surfaces complaints about requests that can't use a stored conversation. The plain chat path throws that error at pet owners.

Both paths use message threads (beta), and the error is `thread_unsupported_request`. A tool runner that creates its own thread is set by default to carry on without `thread`. An SDK thread helper that the developer creates passes the error to application code unless told otherwise. The fix is to create the helper with `UnsupportedRequestBehavior` set to `ContinueUnthreaded`.

Names vary by SDK. Python uses `unsupported_request_behavior` with `continue_unthreaded`, and Ruby uses that option with `:continue_unthreaded`. TypeScript and PHP use `unsupportedRequestBehavior` with `continue_unthreaded`, and Java pairs it with `CONTINUE_UNTHREADED`. Go sets `UnsupportedRequestBehavior` to `BetaMessageThreadUnsupportedRequestBehaviorContinueUnthreaded`.